Owen's board materials are spread across his laptop: the March workbook in Downloads, the January deck on the desktop, and a note about non-recurring items somewhere else. He is an analyst at a construction firm and wants Claude Cowork to build the exec slides from all three.

The way to do this in Cowork is a working folder. Owen drags the variance workbook, last quarter's deck and the list of known one-timers (the non-recurring items) into one folder and points Cowork at it:

```
FY26-Close / Board-prep / March
  variance-mar-2026.xlsx
  Q4-board-finance.pptx
  known-one-timers.md
```

The folder path appears in Cowork's chat bar. Cowork reads its inputs from that folder and writes the finished .pptx back to the same place, next to the files it was built from.